One helper function builds every Claude request for a podcast-hosting service, and its author hard-coded a single "no reasoning" setting for all models. Episode-tagging calls succeed on one model and return 400 errors on another.

The Messages API has two `thinking.type` values that turn off thinking, Claude's reasoning before an answer: `"disabled"` and `"between_tools"`. A model accepts one of them or neither. Claude Haiku 5.5 takes `"disabled"` and Claude Sonnet 5.5 takes `"between_tools"`, both at `high` effort or lower, while Claude Sonnet 5.6 always thinks. With either value, `thinking` takes no other field.

The helper can ask the Models API first, as in this Python SDK code:

```python
client = anthropic.Anthropic()

model = client.models.retrieve("claude-haiku-5-5")

if model.capabilities:
    types = model.capabilities.thinking.types
    print("disabled:", types.disabled.supported)
    print("between_tools:", types.between_tools.supported)
```

Sending a value whose `supported` is `false` returns a 400 error.